A four-direction proposal prompt gives Claude Opus 4.8 a step to complete before any building starts. The model lists visual directions tailored to the brief, the user selects one, and only that one gets implemented:

```text
Before building, propose 4 distinct visual directions tailored to this brief (each as: bg hex / accent hex / typeface — one-line rationale). Ask the user to pick one, then implement only that direction.
```

This breaks the model's default house style and gives users control. It produces meaningfully different directions across runs, so use it where you previously relied on `temperature` for design variety.